Staff at a publishing house report that synchronized files have disappeared from their Claude organization. The IT generalist needs to know whether a cleanup was launched and whether it has finished.

The activity feed in Anthropic's Compliance API, `GET /v1/compliance/activities`, includes data-deletion types that mark both ends of the process. `org_sync_deleting_synchronized_files_started` records that the organization started deleting synchronized files, and `org_sync_synchronized_files_deleted` records that the synchronized files were deleted. A separate type, `org_product_data_deletion_requested`, records that deletion of a product's data for all members of the organization was requested; it logs the request itself. He includes all three to see which kind of deletion was involved:

```http
GET /v1/compliance/activities?activity_types[]=org_sync_deleting_synchronized_files_started&activity_types[]=org_sync_synchronized_files_deleted&activity_types[]=org_product_data_deletion_requested
```

The list is paginated, and it is complete only when `has_more` is `false`.